The parts-lookup tool in a car-repair assistant returns raw supplier data: long, and cluttered with fields that a mechanic never needs. Its PHP developer wants to tidy that output, and to mark a large service manual result for caching, without editing a tool function that another app shares.

The tool runner in the Claude SDKs (beta, PHP included) allows result modification. The runner normally executes a tool and feeds its result back to Claude automatically, but the developer's code can mutate the result before it goes back. Two typical changes match his goals: transforming the output, such as removing the unwanted supplier fields, and adding `cache_control` to the result for prompt caching.

The hook is an SDK helper feature rather than a separate API parameter, and using it doesn't require a hand-written loop.